**Q: Our platform just got approved by Anthropic for eligibility lists. Can someone give me a curl command to try against the Claude API directly?**

Set `ELIGIBILITY_LIST_ID` to the ID of the version you want (it starts with `elst_`) and `ANTHROPIC_API_KEY` to your key, then run:

```bash
curl https://api.anthropic.com/v1/user_profiles/eligibility_lists/$ELIGIBILITY_LIST_ID \
    -H 'anthropic-version: 2026-10-21' \
    -H 'anthropic-beta: platform-efs-attestation-2026-11-05' \
    -H "Authorization: Bearer $ANTHROPIC_API_KEY"
```

This calls the beta Get Eligibility List endpoint with a GET request. The API key travels as a bearer token in the `Authorization` header. On success you receive a 200 response with a `BetaEligibilityList` object for that one version. The approval you mention matters, since only platforms approved for this can call the endpoint.